In a chemistry lab's notebook assistant, instruments appear as MCP servers, and a researcher may power up the spectrometer an hour into a conversation. The code regenerates its tool list whenever a server connects or drops.

On Claude models with preserved thinking, such as Claude Mythos 5.2, editing a non-deferred tool in `tools` invalidates the conversation's existing thinking, and the request can get a 400 error from the prefix check. The `tools` parameter therefore stays the same on every request.

To make the spectrometer available, the assistant appends a system message (a `role: "system"` entry in `messages`, on a model that accepts them) containing a `tool_addition` block. To withdraw a tool, the block is `tool_removal`. These requests need the beta header that matches the case. Plugins that connect mid-conversation are handled identically, and the appended message remains in later requests.